# Review checklist: value shapes in an `anthropic_beta_deployment` configuration

These questions help in reading a Terraform change to the `anthropic_beta_deployment` resource, which the Anthropic Terraform provider uses to deploy an agent.

**Is message text nested?** Within `initial_events.user_message.content`, a text block is an object holding a `text` string:

```terraform
text = { text = "Compile yesterday's orders into report.md." }
```

**Does a base64 image state its type?** An image's `source.base64` takes the Base64-encoded bytes in `data` and the MIME type in `media_type`. Examples of types are "image/png", "image/jpeg", "image/gif" and "image/webp".

**Is the budget amount a string in minor units?** The required `budget.limit.max_list_cost.amount` is an integer decimal string without leading zeros, a type that avoids any float rounding. Someone who wants $25.00 writes "2500". The value "50" means fifty cents, not fifty dollars.

**Is the currency "USD"?** The required `currency` beside it is an uppercase ISO-4217 code from a closed set. That set currently holds only "USD" and grows only when a new currency is priced.

**Are there fields inside `async_tools`?** This attribute controls whether the agent keeps working and responding while tool calls run. Its optional `disabled` and `enabled` attributes have no fields in the schema. Removing `async_tools` keeps the current value, so turning async tools off means setting `disabled`.

**Did the token version change with the token?** The GitHub token in `resources.github_repository.authorization_token_wo` is never stored by Terraform, which therefore cannot detect a new value. Set `authorization_token_wo_version` to any number and change it with every token change. That sends the configured token to the API in place, while the number is not sent.